**Q: If `/clear` runs during a session, my Python Agent SDK chat app keeps showing the old history. I figured the connection would drop and I could use that as my signal, but it stays open. What should I watch for?**

Watch for `ConversationResetMessage`. The Python Agent SDK (`claude-agent-sdk`) emits this message when the conversation is replaced without ending the connection, such as after `/clear`. An open connection is therefore expected, and the message is your cue that a fresh conversation has begun and the displayed history can be cleared.

`ConversationResetMessage` requires Python Agent SDK 0.2.137 or later, so upgrade if you're on an older release. The dataclass has three string fields: `new_conversation_id`, `uuid`, and `session_id`.